A municipal library consortium runs its catalog site in PHP, its desktop tools in C#, and its deployment utilities in Go. One developer must decide where to put the code that sets up keyless machine access to Claude, and wants to see what it looks like in each language.

All three Anthropic SDKs expose Workload Identity Federation (WIF) management from the Claude Admin API. C# and Go share capitalized names:

```
client.Organization.ServiceAccounts
client.Organization.Federation.Issuers
client.Organization.Federation.Rules
```

PHP uses arrows and a camel-case name for service accounts:

```
$client->organization->serviceAccounts
$client->organization->federation->issuers
$client->organization->federation->rules
```

A service account is the non-human identity a federated token acts as, an issuer registers an OIDC identity provider, and a rule binds an issuer to a service account. Whichever SDK is chosen, requests need an OAuth token with the `org:admin` scope, which the SDK sends from `ANTHROPIC_AUTH_TOKEN`. Admin API keys are not accepted.